"Sprint contracts" is one of the next-layer patterns listed in the README of anthropics/cwc-long-running-agents, Anthropic's repository of harness primitives for long-running Claude agents. Under this pattern, the builder agent and the evaluator agent agree, feature by feature, on what "done" means. They write that agreement to a file, and the hook enforces it.